# Briefing: Scenario and Slide Templates for Competitive Analysis

**Where the templates live.** The Market Researcher is an agent plugin in anthropics/financial-services, a GitHub repository published by Anthropic. The plugin's competitive-analysis skill keeps three extra templates in references/schemas.md, separate from its main SKILL.md file. One covers M&A transactions, one covers scenario analysis, and one sets out the structure of a slide. This briefing describes the last two.

**The scenario analysis table.** Three rows, labeled Bull, Base and Bear, lay out the optimistic, central and pessimistic cases.

| Scenario | Probability | Valuation | Key Assumptions |
|---|---|---|---|
| Bull | XX% | $XXB | [Specific, quantified] |
| Base | XX% | $XXB | [Specific, quantified] |
| Bear | XX% | $XXB | [Specific, quantified] |

Each scenario receives a probability written as a percentage and a valuation in billions of dollars. The placeholder in the final column asks for key assumptions that are specific and quantified.

**The slide structure.** A slide has three parts, stacked from top to bottom. The top carries the headline, marked in the template as "[Insight headline, not topic]", so it states an insight instead of naming a subject. The main content sits in the middle. A footer line closes the slide in the form "Source: [Citation] ([Date])".

**A caution from the repository.** The README for anthropics/financial-services says that nothing in it constitutes investment, legal, tax or accounting advice, and that its agents do not make investment recommendations. Users are responsible for verifying outputs.